Older Claude API code that sends `anthropic-beta: computer-use-2024-10-22` for its bash tool and goes through the SDK's beta namespace is meeting the two requirements of the tool version `bash_20241022`. That version is limited to the retired Claude Sonnet 3.5 model from October 2024, so no other Claude model can be paired with it. For new work, the recommended bash tool version is `bash_20250124`, which needs no beta header.